Ultracode is a Claude Code setting and is not one of the effort levels, which control how hard the model works. For substantive tasks, Ultracode has Claude orchestrate dynamic workflows, fanning the work out to multiple agents. It operates at whichever effort level the session is running, so it does not take the place of an effort choice such as low, the default or max.